A chief operating officer at a credit fund is comparing vendors and has two questions for each one. Which AI is doing the analysis, and what material do its answers rest on? His analysts face more loan documents and data than they can read in the time they have.

For Hebbia, a financial services AI platform, the first answer is Claude: Claude powers Hebbia's analysis. Hebbia's Claude Marketplace listing says this allows a team to get through large volumes of documents and data "quickly and carefully." The listing answers his second question as well, stating that everything stays grounded in the firm's own data, documents, and knowledge. For the credit fund, that means the analysis would rest on the fund's own material.